**Claude Skills API, fetch one skill by ID: method and path?**

Use `GET` with the skill's ID as the last path segment. The Skills API on Claude Platform names this operation Get Skill:

```
GET /v1/skills/{id}
```

For a custom skill whose ID is `skill_abc123`, the request line reads `GET /v1/skills/skill_abc123`. Dropping the ID gives you `GET /v1/skills`, which is List Skills rather than a single lookup. The same `/v1/skills/{id}` path also accepts `DELETE`, which is Delete Skill, so check the method if you build requests programmatically. Versions of the skill have separate routes one level further down, beginning with `/v1/skills/{id}/versions`.